Three friends who left salaried jobs compare notes over lunch. One freelances as a translator under her own name, one runs a landscaping company of which he is the only member, and one co-owns a bakery as a partner. Each asks whether the Social Security and Medicare charge on people who work for themselves reaches them.

That charge is self-employment tax, or SE tax. According to the calculation assumptions in the tax-season-organizer skill, part of Anthropic's Small Business plugin, SE tax applies to sole proprietors, single-member LLCs and partners. The translator is a sole proprietor, the landscaper has a single-member LLC, and the baker is a partner, so all three are covered. The skill's table of business types adds that in a partnership or multi-member LLC the tax falls on earned income. The rates the skill lists for this tax are 2025 figures.